**Q: I want to set `microsoftAuthBroker: required` through our Claude apps gateway. Some people run older Claude Desktop builds, but I assume those just ignore a value they don't recognize?**

They don't ignore it. Claude Desktop releases that predate the `required` value read it as `disabled`, which is not what you asked for. Set this in a policy's `desktop` block in `gateway.yaml` only after every member's Claude Desktop supports the value:

```yaml
desktop:
  microsoftAuthBroker: required
```

The gateway has its own minimum as well: the `required` value needs Claude Code v2.1.281 or later on the gateway server. Update Claude Desktop across all members' machines first, confirm the server version, and then deploy the policy change.